`rate_limit_id` is the path value that names the rate limit group in `POST /v1/organizations/workspaces/{workspace_id}/rate_limits/{rate_limit_id}`, the Claude Rate Limits API (Admin API) call that sets workspace limits. It looks like `rlt_01NwFawrTvAijwqn8AjKVBPS`. Two places supply it: the `id` field of the group's entry from the organization rate limits endpoint, and the `rate_limit_id` field of the group's entry from the workspace list endpoint. The IDs aren't the same across organizations, so look them up separately in each one you manage.